A farm-management app exposes a function named `fetch_met_obs`, described only as "Station readings". Growers ask about the weather, and the function goes unfound among the hundreds that Claude loads on demand. The developer had assumed that searches would target exact function names.

With `tool_search_tool_regex_20251119`, the regex variant of the Claude API's tool search tool, searches use broad patterns such as `".*weather.*"`, not exact matches. This behavior is described for the feature generally, whose supported models include `claude-opus-5-6` and `claude-sonnet-5-6`. Patterns are checked case-insensitively against tool names, descriptions, argument names and argument descriptions.

Adding common keywords to the description improves discoverability:

```json
{
  "name": "fetch_met_obs",
  "description": "Get weather readings: temperature, rain and wind for a field",
  "input_schema": { "type": "object" },
  "defer_loading": true
}
```

The pattern `".*weather.*"` now matches the description, and the function name stays unchanged.